**Q: When the /pre-meeting skill in Anthropic's Claude for Financial Advisors plugin pulls in published research, does Claude condense it to fit the prep doc?**

No. A subagent named `claude-for-financial-advisors:research-read` reads the connected research platform and returns entries for each topic, and the skill tells Claude to place those entries in the prep doc's research block as the subagent wrote them. They go in the order the topics were searched, with wording, citations and links unchanged. Claude is told not to summarize them, merge them, reword them or add to them. That last rule extends to disclaimers: Claude adds no "not a recommendation" line to the research block.